Nadia joined a logistics company on Monday and has just connected Claude Code to the company's LLM gateway, the proxy her organization runs between Claude Code and the model provider. She set the base URL and her credential, and a test prompt got a normal reply. A teammate then sent her a long list of extra variables to paste in "just in case."

She can ignore the list for now. Claude Code has further gateway settings: custom headers through `ANTHROPIC_CUSTOM_HEADERS`, model discovery through `CLAUDE_CODE_ENABLE_GATEWAY_MODEL_DISCOVERY`, a credential-fetching command through `apiKeyHelper`, and `CLAUDE_CODE_DISABLE_NONESSENTIAL_TRAFFIC` for background requests. These cover cases beyond the base URL and credential. Nadia should set one only when her administrator's instructions ask for it, when her network's egress rules require it, or when troubleshooting a gateway error points to it.